**No Excel add-in or Claude Science sessions in our local list, and older content is gone. HIPAA readiness is enabled on the org. Related?**

Yes, both follow from that setting. When a Claude Enterprise organization has HIPAA readiness enabled, the Compliance API's local session endpoints (`/v1/compliance/apps/sessions/local`, for sessions on users' machines) return only Cowork and Claude Code sessions. Local sessions from Claude Science, Claude for Microsoft 365, the Google add-ins, and Claude in Chrome are left out. Captured session content is stored for 30 days in these organizations. Otherwise, local sessions are kept for 6 years by default, or for the organization's custom conversation retention period when a finite one is set.